**Self-test: four questions on web domain fields for Claude Managed Agents**

**1. Your Messages API code already sets `allowed_domains`. Where does the field go in Managed Agents?**

A Messages API request carries `allowed_domains` or `blocked_domains` on its `web_search` or `web_fetch` tool. Managed Agents (beta header `managed-agents-2026-04-01`) keeps those names and moves them to the agent toolset, where each list is limited to 64 domains.

**2. A Go developer cannot find `allowed_hosts` or `configs` in the SDK. What should they look for?**

`AllowedHosts` and `Configs`. Go and C# start these names with a capital, which also gives `AllowedDomains`, `BlockedDomains`, `UserLocation` and `MaxContentTokens`. Java and PHP use a lowercase first letter: `allowedHosts`, `allowedDomains`, `blockedDomains`, `userLocation`, `maxContentTokens`.

**3. A cloud environment uses `limited` networking, and its host list `allowed_hosts` is `["example.com"]`. The agent's enabled `web_fetch` tool allows `docs.example.com`. What happens when a session is created?**

The request fails with a 400 error. Under `limited` networking, each `allowed_domains` entry on an enabled web tool has to sit within `allowed_hosts`. An `allowed_hosts` entry names exactly one host unless it begins with `*.`, so `example.com` does not include `docs.example.com`. The confusion usually comes from the tool's own entries, which do extend to subdomains.

**4. Name the fixes, and say whether updating a running session avoids the check.**

One fix widens the environment: `["docs.example.com"]` or `["*.example.com"]` both contain the entry. The other fix deletes `docs.example.com` from the tool's `allowed_domains`. A session update offers no way around the rule, because an update that adds an entry outside `allowed_hosts` fails with a 400 error too.